# Troubleshooting: the method you expected is missing from the Managed Agents client

**Symptom.** Python or TypeScript code for Claude Managed Agents (beta) names a method under `client.beta` that the SDK doesn't have. The name usually came from assuming that every resource has the same verbs. Look up the attempted name below.

**`sessions.resources.create`.** Session resources are attached with `client.beta.sessions.resources.add`. No `create` exists on this resource. The remaining methods are `retrieve`, `update`, `list` and `delete`, which means `sessions.resources.archive` is missing as well.

**`agents.delete`.** An agent supports `create`, `retrieve`, `update`, `list` and `archive`. Think before substituting `archive`, because it is permanent: the agent turns read-only, new sessions cannot reference it, and nothing unarchives it.

**`sessions.threads.delete`.** Session threads share that limit. Their methods are `list`, `retrieve` and `archive`. The expectation often comes from environments, sessions, vaults, credentials and memory stores, which do provide both `delete` and `archive` next to `create`, `retrieve`, `update` and `list`.

**`agents.versions.retrieve`.** The agent versions resource has one method, `client.beta.agents.versions.list`. Code that needs version information lists the versions.

**`sessions.threads.events.send`.** Sending exists only at session level, as `sessions.events.send`, alongside `list` and `stream`. A thread's events can be read with `sessions.threads.events.list` or followed with `sessions.threads.events.stream`.

**The same gaps in Go.** The Go SDK mirrors these method sets under `client.Beta`. Use `Sessions.Resources.Add` to attach a resource and `Agents.Versions.List` to see versions. If `Stream` fails to compile, the name to use is `StreamEvents`, in both `Sessions.Events.StreamEvents` and `Sessions.Threads.Events.StreamEvents`.